An invoice-matching agent at a wholesale supplier has been on hold for ten days while its developer traced a bug. The server is self-hosted Claude Managed Agents on Docker Compose. He intends to turn the agent back on in the morning and collect the old sessions' files after lunch.

The files might be gone by then. On Docker Compose, the next check after an agent is unpaused can delete a `/workspace` volume that is past the idle limit. That check runs hourly or at a restart. Idle time can keep counting during a pause, and ten days is beyond the 7-day default of `CMA_SANDBOX_WORKSPACE_KEEP` in `.env`.

He should act before unpausing. He can copy the files by mounting each `<project>-ws-<session-id>` volume read-only. An administrator can also reset the idle time by sending each idle or `paused` session an update session request with no changes, just before the unpause.